A general contractor, Luis, is in a standoff with a steel supplier that has refused three times to change its delivery terms. He needs to know what to do first, what to try when the supplier stays put, and when to hand the matter to an expert.

The review offered by What If the Tactician Built This, a Claude marketplace plugin from Lex of SigmaStudioz, addresses those three questions. A user gets it by asking to have the Tactician take a look. According to the plugin's listing, the review puts "reversible steps first with the risky one rehearsed," so moves that can be undone come early and the risky step is practiced. It has "the loop changed when a party will not move," which matches the supplier's repeated refusals. It also gives "the exact execution with the point where a specialist takes over."